Anthropic's Support team can restore the account data of a Claude Console organization that was deleted by accident. This is possible only within seven days of the deletion; after seven days the deletion cannot be reversed. To have a deleted Console organization's data restored, the person who wants to revert the action contacts Support for assistance.